**Q: Can Sonnet or Haiku be used for Claude Managed Agents workflow runs, or is that an Opus-only thing?**

All three families are covered. Workflow runs are beta executions of multi-agent programs that an agent writes, and these Opus, Sonnet and Haiku models support them:

- **Haiku:** `claude-haiku-5-5`, `claude-haiku-4-5-20251001`
- **Sonnet:** `claude-sonnet-5-6`, `claude-sonnet-5-5`, `claude-sonnet-5`, `claude-sonnet-4-6`
- **Opus:** `claude-opus-5-6`, `claude-opus-5-5`, `claude-opus-5`, `claude-opus-4-8`, `claude-opus-4-7`, `claude-opus-4-6`, `claude-opus-4-5-20251101`

Two of these IDs carry a date suffix, `claude-haiku-4-5-20251001` and `claude-opus-4-5-20251101`, so copy them exactly. Several Fable and Mythos models are supported as well.